Over 100 geographies and $226 billion in quarterly trading volume are the figures Anthropic's case study gives for the platform of one cryptocurrency exchange that uses Claude. That exchange is Coinbase. Three of its systems run on Claude, namely the help center search, the agent assist tool for human support staff, and the AI-driven chatbot that handles customer support.